An account director worries that customers will feel shortchanged if they learn that software does part of the analysis on their campaigns. She looks for evidence of how clients elsewhere reacted. JAKALA, a data and AI company headquartered in Milan, reported in Anthropic's case study that client satisfaction scores rose 35 to 40 percent on the accounts running its hybrid agent model. The increase was measured through structured client feedback cycles.

In that model, Claude-based agents analyze the client's ad-account data, flag anomalies and propose specific actions, and a human pod keeps review, approval and execution. The figure covers only those hybrid-managed accounts and not JAKALA's entire client base. On the same accounts, the campaign-optimization cycle fell from 5 to 7 working days to under 24 hours.